A history that could not be searched is never reported as a first occurrence. When the quality document library is out of reach, the value `no_searchable_history` is recorded. A missing template has a fallback too: without the plant's or customer's controlled form, the nonconformance report (NCR) takes a neutral structure that still answers the four questions (the finding, the requirement, the quantity and the parts' location), with a flag saying the controlled template was unavailable. Both fallbacks are defined in `ncr-writeup`, a skill in the Claude for Manufacturing plugin.